Priya, a data engineer, keeps her team's plugin catalog in a folder on her laptop. She tried to register it in Claude Code with a relative path and got `Path does not exist: <path>`, even though she could see the folder in her file browser.

In Claude Code, such a catalog is called a marketplace, and `marketplace add` prints this error when nothing exists at the local path it receives. A relative path is resolved against the current directory, and Priya had started her session in a different project folder. The message shows the resolved path, so she should read it first. Then she has two fixes: run the command from the directory where the relative path begins, or give an absolute path to the marketplace directory:

```text
/plugin marketplace add /home/priya/team-marketplace
```